**Why Chromium and rootless Podman can both break under Claude Code on Linux**

On Linux and WSL2, Chromium may stop with `No usable sandbox!`, rootless Podman may print `cannot clone: Operation not permitted`, and a command may report `unshare: unshare failed: Operation not permitted` while Claude Code's Bash sandboxing is on. No single remedy covers all three, so read the exact message before changing anything; `Ctrl+O` opens the transcript viewer, which shows a failed command's error. What the cases share is the kind of program involved: programs that create user namespaces can fail inside a sandboxed command.